Two exports have to be requested up front when a business has no ledger connected: a P&L export and one listing payments at the payee level. With MYOB, NetSuite, QuickBooks, Xero, or Zoho Books connected, the ledger requirement is met. Gusto, PayPal and Stripe are drawn on if connected, with CSV upload as the alternative. These are the data requirements of tax-prep, a skill in the small-business plugin in Anthropic's knowledge-work-plugins repository.